One script sometimes has to both define a Claude Managed Agents agent and start its sessions (individual runs). The risk is that each execution builds another agent, which ranks as the #1 anti-pattern for Managed Agents and comes from leaving `agents.create()` unguarded alongside `sessions.create()`. The remedy in Python is to skip creation whenever a saved ID exists, using `if not os.getenv("AGENT_ID"):`. Inside that guard sits the one-time SDK setup that serves as the fallback to `ant apply`: `environments.create()` first, `agents.create()` second, with both IDs stored afterward.